The minimal curl pattern for Claude's beta Token Count API on Google Cloud (Google managed) posts a small JSON body to `count-tokens:rawPredict`. It counts the tokens of a one-turn conversation for `claude-opus-5-5` without creating a Message:

```bash
curl https://aiplatform.googleapis.com/v1/projects/$ANTHROPIC_VERTEX_PROJECT_ID/locations/global/publishers/anthropic/models/count-tokens:rawPredict \
    -H 'Content-Type: application/json' \
    -H "Authorization: Bearer $(gcloud auth application-default print-access-token)" \
    -d '{"anthropic_version": "2026-10-21", "model": "claude-opus-5-5", "messages": [{"content": "Hello, world", "role": "user"}]}'
```

The project ID comes from `$ANTHROPIC_VERTEX_PROJECT_ID`, and the gcloud CLI supplies the bearer token.